Bond relative value under a rate shock is a question for a fixed-income desk, funding rates and on-chain liquidity concern a digital-asset desk, and pricing compared across venues serves an event-contract desk. All three can go to Claude, which pulls prices through market-data connectors. They are the examples of cross-asset questions given in "The AI Investment Firm", Anthropic's guide.